# When time is the fix: transient session 404s in the Claude Compliance API

Most 404 responses from the Claude Compliance API describe something that will not come back, but two responses from the session endpoints can clear with no change to the request. The API distinguishes remote sessions, which run in the cloud, from local sessions, which run on users' machines.

The first case is a remote session that has not started. While its `status` is `pending`, no transcript exists, and `GET /v1/compliance/apps/sessions/remote/{session_id}/messages` answers with this `not_found_error` message:

```text
Remote session not found.
```

The same words also appear when the `cse_...` ID never existed, when the session was deleted, and when it belongs to an organization that the calling key cannot read. The list at `GET /v1/compliance/apps/sessions/remote` helps separate these cases. A `pending` entry means that the read should be repeated after the status changes. A session that has disappeared from the list was deleted, and its transcript cannot be retrieved.

Local sessions have no equivalent waiting period. They are never provisioned, so they have no `pending` state, and `Local session not found.` has no transient form.

The second case affects the local endpoints as a group. `Local sessions are not available.` is returned, even by the list endpoint, while those endpoints are unavailable to the parent organization. The session ID plays no part, and no key, scope, or setting on the customer's side changes the response. The condition can be temporary. If it lasts, the next step is to contact your Anthropic representative and supply the value of the `request-id` response header.